**The slide deck is missing from the archive**

Hiro maintains a job that saves a consulting team's Claude conversations. A consultant asks for the slide deck that Claude produced for her last week. The archive holds the brief she attached, but no deck.

The job reads only one of two lists. In the Claude Compliance API's Get chat messages response (`GET /v1/compliance/apps/chats/{claude_chat_id}/messages`), a message's `files` holds uploads attached to the message. Downloadable files that the assistant created through tool use, such as a PDF, spreadsheet or slide deck, appear separately in `generated_files`, which is an array or null.

The two kinds have different download paths:

```
GET /v1/compliance/apps/chats/files/{claude_file_id}/content
GET /v1/compliance/apps/chats/generated-files/{claude_gen_file_id}/content
```

Hiro adds a loop over `generated_files` and passes each entry's `id` to the second path to fetch what the assistant made.